**Q:** Go SDK, Claude Managed Agents: which call makes a cloud environment, and what ID comes back?

**A:** Use `client.Beta.Environments.New`. It takes a context and `anthropic.BetaEnvironmentNewParams`, and returns the environment plus an error. `Config` is a union type, so you select the cloud variant by setting `OfCloud`:

```go
environment, err := client.Beta.Environments.New(ctx, anthropic.BetaEnvironmentNewParams{
    Name: "my-dev-env",
    Config: anthropic.BetaEnvironmentNewParamsConfigUnion{
        OfCloud: &anthropic.BetaCloudConfigParams{
            // cloud settings such as Networking go here
        },
    },
})
if err != nil {
    panic(err)
}
fmt.Println(environment.ID) // env_...
```

The returned `environment.ID` has the form `env_...`. This in-code route suits programmatic provisioning. The recommended alternative is defining environments as version-controlled files and syncing them with the Anthropic CLI's `ant apply`.